**One outbound door for every tenant**

Farah administers the network for a logistics software vendor. Its Claude Agent SDK agents serve several freight companies from shared containers, and all of them reach the internet under a single list of permitted sites and a single set of credentials. She wonders what happens if one company's agent is compromised.

A multi-tenant Agent SDK deployment should apply per-tenant egress rules at its proxy, the component that outbound traffic is routed through. The rules can take the form of distinct outbound IPs, distinct credentials or distinct domain allowlists. With them in place, a compromised tenant cannot exfiltrate data via another tenant's outbound policy.

Farah splits her single policy into one per freight company. Agents still need outbound HTTPS to `api.anthropic.com`, or to the provider's regional endpoint on Amazon Bedrock or Google Cloud's Agent Platform.